**What's the "relay"? I never deployed one, but the tunnel client of our Claude Enterprise MCP tunnel logs `relay disconnected, reconnecting`.**

In the tunnel client's log, `relay` is the name for Anthropic's tunnel endpoints. The line is expected: Anthropic can close a connection at any time, during its own deployments for example. The tunnel client reconnects by itself, and new requests travel over another open connection.

Treat it as a real connection problem in any of three situations: the `attempt` value keeps rising, all connections stay down for more than 1 minute, or a pod stops being Ready. Then troubleshoot it as a tunnel client that never connects, by running the client's `doctor` command and fixing the check that fails.